**A free Atlas cluster for the Managed Agents database tutorial**

An M0 cluster, the free option on MongoDB Atlas, is sufficient for trying out a real database behind a Claude Managed Agents agent. Take that cluster's SRV connection string and assign it to the environment variable `MONGO_URI`, and keep `ANTHROPIC_API_KEY` set as well. The notebook that needs this connection string is `CMA_with_mongodb_atlas.ipynb`, the MongoDB cookbook under `managed_agents` in Anthropic's GitHub repository anthropics/claude-cookbooks.